"Read and write should be enough," says the cloud administrator at a board-game publisher, preparing access to a new S3 bucket for the rules-checking agent that designers will send draft rulebooks to. The agent's server runs on Kubernetes.

Read and write fall short. For the Files API preview on self-hosted Claude Managed Agents, the server's workload identity needs specific access to the file store bucket, and it depends on the cloud:

- **Amazon S3:** permission to get, put, delete, and list objects, and to abort multipart uploads.
- **Google Cloud Storage:** the Storage Object User role.
- **Azure Blob Storage:** the Storage Blob Data Contributor role.

The publisher is on S3, so the administrator adds delete, list, and abort-multipart-upload permissions to get and put. Each server tests the store at startup by writing, reading, and deleting an object, and logs the result. No other deployment should be given access to this bucket.